Microsoft Foundry (hosted on Anthropic) makes interleaved thinking, meaning thinking between tool calls, available through the Messages API on these models: Claude Fable 5.2, Claude Mythos 5.2, Claude Fable 5.1, Claude Mythos 5.1, Claude Fable 5, Claude Mythos 5, Claude Opus 5.6, Claude Opus 5.5, Claude Opus 5, Claude Opus 4.8, Claude Opus 4.7, Claude Opus 4.6, Claude Sonnet 5.6, Claude Sonnet 5.5, Claude Sonnet 5, Claude Sonnet 4.6 and Claude Haiku 5.5. Claude Models on Google Cloud (Google managed) has exactly the same list.